**SDK accumulator helpers for tool input**

An accumulator helper is the part of a Claude SDK that assembles streamed tool input for you. The Claude Messages API delivers a tool call's input as string fragments in `input_json_delta` events, and where the SDK provides a helper, it handles putting them together. Manual accumulation, in which your own code concatenates the fragments and parses the result, fits two situations: the SDK has no helper, or you want full control over how the input is assembled.